**Q: My participant list sometimes shows people who already left the session. How does the Zoom plugin say an Android Video SDK app should keep its screen current?**

What you describe is stale participant state, meaning the screen shows an out-of-date picture of who is in the session. The Android design guidance in the Video SDK skill of the partner-built Zoom plugin, in Anthropic's knowledge-work-plugins repository, addresses it with one rule: "Drive UI from SDK event streams to avoid stale participant state." The Zoom Video SDK emits participant and media events, and the plugin's architecture routes them back to the Android UI layer. Let those events determine what the participant list displays.